**Q: Hi! I'm looping over the messages from the TypeScript Agent SDK and logging them, but I get objects. How do I print just what Claude said?**

Each item is an `SDKMessage`. Keep the ones whose `type` is `"assistant"`, then take the text blocks from `msg.message.content` and join them. A small helper does it:

```typescript
import { type SDKMessage } from "@anthropic-ai/claude-agent-sdk";

function getAssistantText(msg: SDKMessage): string | null {
  if (msg.type !== "assistant") return null;
  return msg.message.content
    .filter((block) => block.type === "text")
    .map((block) => block.text)
    .join("");
}
```

Call it inside your `for await` loop and log the result when it has text. The pattern is identical for messages from `query()` and for messages from `session.stream()` in the V2 session API, which exists only through Agent SDK 0.2.x and was removed in 0.3.142.